The Claude Code security review GitHub action starts working once it has been installed and configured for a repository. It triggers automatically when a new pull request is opened and reviews the code changes for security vulnerabilities. Its findings appear as inline comments on the pull request, which state the identified concerns and the recommended fixes. These automated reviews should complement manual code reviews, not replace them.